**Q: Which Zoom meeting events does the plugin's sample webhook handler act on, and what does each one change?**

Four events change state. The `/webhooks/zoom` handler in the chaining example of the partner-built Zoom plugin (Anthropic's knowledge-work-plugins repository) keeps meeting state in memory, keyed by `payload.object.id`, and applies these updates:

```js
if (evt === 'meeting.started') state.status = 'in_progress';
if (evt === 'meeting.ended') state.status = 'ended';
if (evt === 'meeting.participant_joined') state.participants += 1;
if (evt === 'meeting.participant_left') state.participants = Math.max(0, state.participants - 1);
```

`meeting.started` marks the meeting `in_progress`, and `meeting.ended` marks it `ended`. A `meeting.participant_joined` event raises the participant count by one. A `meeting.participant_left` event lowers it by one, but the count never drops below zero. After updating, the handler returns status 200.